The `low` effort setting was tested with three Claude models, each working alone, on Chartography, Surge AI's chart-reading benchmark, in Anthropic's implementation on Claude Managed Agents. Claude Opus 5.5 led on both price and accuracy, scoring 68.7 at about $0.03 USD a chart. Claude Fable 5.1 followed with 62.5 at $0.15 USD. Claude Opus 5 was last on both counts, with 49 at $0.16 USD. These scores compare across Anthropic's own configurations only and do not line up with the published leaderboard.